Knowing what you want to achieve and what it will take, knowing what various AI systems are able to do, and splitting the work strategically between a human and an AI are three distinct skills. Claude Academy's AI Fluency Framework Foundations course names them Problem Awareness, Platform Awareness and Task Delegation, in that order. Together they make up Delegation, the first core competency of AI Fluency.